Administrators alone can see certain agents and sessions in the browser console of a self-hosted Claude Managed Agents server. People with the `developer` or `user` role are shown only the agents and sessions created under their own sign-in. One group that stays out of their view, and which includes what the quickstart makes, is the agents and sessions created with the server API key.